`skills`, `description` and `metadata` are optional fields of an agent in Claude Managed Agents (beta), and each has its own purpose. `skills` attaches Skills, which supply domain-specific context with progressive disclosure. `description` says what the agent does. `metadata` accepts arbitrary key-value pairs, kept for your own tracking. The C# and Go SDKs capitalize the three names as `Skills`, `Description` and `Metadata`.